An engineer at a veterinary-clinic chain compares laptop usage notes against the Claude sessions that her reporting script retrieves, and the script comes up short. It also shows nothing about a spreadsheet that sat unopened in a working folder during one session.

The script uses the local session endpoints of the Compliance API on Claude Platform, which cover sessions on users' machines for Claude Enterprise. Three exclusions apply:

- Local sessions for which zero data retention is in effect are not included.
- In organizations with HIPAA readiness enabled, local sessions from products other than Cowork and Claude Code are not included.
- On-device activity that is never sent to Anthropic, such as local files that Claude did not read, is not captured.

The third point explains the spreadsheet. For the missing sessions, she should check whether either of the first two conditions applies to her organization.